Eight technical foundations are treated as affecting how well a website can be crawled and how it ranks in search: page speed, mobile-friendliness, structured data, crawlability, broken links, HTTPS, Core Web Vitals signals and indexation. Together these eight make up the Technical SEO Checklist that Claude works through when running `/seo-audit`, the search engine optimization skill of the marketing plugin in Anthropic's anthropics/knowledge-work-plugins repository on GitHub.